# Onboarding memo: four rules for whoever maintains our hosted-browser agent

Our agent uses the Claude TypeScript SDK's browser toolset, which is in beta, with a browser from a hosted service. The Python SDK's toolset follows the same rules. "Driver" below means the code that operates the browser for Claude.

**Don't print the connection URL.** A session's connection URL can contain a key. That URL and the provider's API key stay out of three places: logs, tool results, and error text.

**Don't count on our egress policy.** The provider controls outbound connections and host isolation for its browser, and our policy has no effect there. The driver's request hook is the one check we have on the browser's requests. Before changing providers, learn what the new browser's network can reach, and whether sessions are recorded. A recording duplicates everything Claude saw and typed, and the provider's retention terms govern it.

**Don't sign the profile in to accounts we wouldn't give Claude.** The `javascript_exec` member runs script with the authority of the page itself, meaning its cookies, its storage, and its signed-in sessions. It is off by default, and enabling it without a `confirm` approval callable raises a configuration error in the constructor. A script can send page content to any address the browser can reach.

**Don't trust what comes back.** Page text is the obvious case. Screenshots, console entries, network entries, tab titles, and download names are also returned by the page and are untrusted in the same way.